The same button label appears twice when an organization admin makes a new workspace in the Claude Console. The first click on **Create workspace** only opens the form at `platform.claude.com/settings/workspaces/new`, which asks for a name and a color for visual identification. The second click on **Create workspace** finishes the job. Only organization admins can do this, and they begin from the place where workspaces are managed, the Workspaces page at `platform.claude.com/settings/workspaces`.